Part 0 of the cold-start interview in the commercial-legal plugin (anthropics/claude-for-legal) asks who will use the plugin day to day. It offers three options. The first is a lawyer or legal professional: an attorney, a paralegal, or legal ops working under attorney oversight. The second is a non-lawyer with attorney access, such as a founder, business lead, contracts manager, HR or procurement, who has an in-house or outside attorney to consult. The third is a non-lawyer without regular attorney access.